If someone else alters a Slack channel at the moment a script is setting it up through the Claude Tag API, a Claude Enterprise-only beta, the two changes can overlap. The script's request then ends in status `409` without storing any setting, the reply mode exception aside. The channel may have been replaced or removed, which makes the returned ID unreliable, so a script that still wants the channel repeats the setup request. The code for this outcome is `slack_channel_set_up_settings_conflict`.